Two kinds of traffic leave the same server at a furniture retailer. A script that writes product descriptions reaches the Claude API without trouble. Shoppers' questions, which a gateway passes along from the store's web page with every header intact, get rejected.

The difference is the `Origin` header. Browsers add it, and server-side HTTP clients normally don't. The Claude API applies two browser checks only to requests that include `Origin`: the rule requiring `anthropic-dangerous-direct-browser-access: true`, and the block that some organization and workspace settings place on browser requests. A request forwarded as it is keeps the shopper's `Origin` header, so the API treats it as coming from a browser even though a server sent it.

The fix is in the gateway. It should read the shopper's question and then create a new request to the Claude API instead of relaying the one it received.